**Q: Is signing really required before contributing to Claude for Legal? I assumed every contributor has to, even for small stuff.**

Your assumption matches the text. The Claude for Legal Individual Contributor License Agreement v2.2 states that Anthropic, PBC must have a signed Contributor License Agreement (CLA) on file from each Contributor, indicating agreement with its license terms. The stated reason is to clarify the intellectual property license that comes with Contributions, whether they come from a person or from an entity. The agreement also describes whom it is meant to protect: it says it is for the protection of the Contributor as well as of Anthropic and its users.